An exit with code 1 and an error naming a system prompt flag together with its file form can point to an older Claude Code release. Versions earlier than v2.1.283 refused to start a session when `--append-system-prompt` accompanied `--append-system-prompt-file`, or when `--system-prompt` accompanied `--system-prompt-file`. From v2.1.283 onward those two pairs combine. That change does not extend to `--append-subagent-system-prompt` and its `-file` counterpart, which remain mutually exclusive.